`@zoom/react-native-videosdk` is the npm package that wraps the Zoom Video SDK for React Native apps. The React Native Video SDK setup guide in the Zoom plugin, a partner-built plugin in Anthropic's knowledge-work-plugins GitHub repository, makes installing this package its first step:

```bash
npm install @zoom/react-native-videosdk
```